About 200 API calls is what a campaign of 10 rows at 4 candidates each adds up to: 40 designs at roughly 5 calls apiece for autofill, export and polling. Canva's limit, by comparison, is 100 requests per minute per token, and running requests in parallel makes the load worse. These figures are given in `gotchas.md`, the reference file for the canva-creator skill in Anthropic's small-business plugin.